Running one research skill in two places can give two kinds of result: detailed data breakdowns in the Claude for Excel add-in, and a Word document in Cowork. The quality can differ too, since a given skill may suit one app better than another. With permission to work across apps, Claude is able to orchestrate a different app to carry the skill out. The reason for the variation is that Claude adapts each skill to its surface, the app where it is being used.